Suppose an agent needs a page whose address arrived in the result of a custom tool. In a Claude Managed Agents session running async tools, web fetch might not regard that address as having appeared in the session. The fix has two steps on the developer's side. Confirm that the address is an expected one, then pass it to the session inside a `user.message`. Managed Agents is a beta feature that uses the `managed-agents-2026-04-01` header.